**Reference card: retryable classes and fallbacks across the Claude API SDKs**

Two questions come up for any Claude API handler: which exception classes signal a failure worth retrying, and which class catches the HTTP errors left over after the not-found and rate-limit clauses. The retryable categories are 429 (except a 429 from a monthly spend cap), status 500 or higher, and network failures.

| SDK | 429 | 500 or higher | Network | HTTP fallback |
|---|---|---|---|---|
| Python | `RateLimitError` | `InternalServerError` | `APIConnectionError` | `APIStatusError` |
| TypeScript | `RateLimitError` | `InternalServerError` | `APIConnectionError` | `APIError` |
| Ruby | `RateLimitError` | `InternalServerError` | `APIConnectionError` | `APIStatusError` |
| Java | `RateLimitException` | `InternalServerException` | `AnthropicIoException` | `AnthropicServiceException` |
| PHP | `RateLimitException` | `InternalServerException` | `APIConnectionException` | `APIStatusException` |
| C# | `AnthropicRateLimitException` | `Anthropic5xxException` | `AnthropicIOException` | `AnthropicApiException` |

**TypeScript.** Test for the `APIError` fallback only after the `APIConnectionError` check.

**Java and PHP.** Besides the 429 and server-error names above, the two SDKs share `BadRequestException` (400), `PermissionDeniedException` (403), `NotFoundException` (404) and `UnprocessableEntityException` (422). They differ on network errors, as the table shows, and on 401, which is `UnauthorizedException` in Java and `AuthenticationException` in PHP.

**C#.** The class names carry an `Anthropic` prefix. The fallback `AnthropicApiException` is the base class, and `Anthropic4xxException` is a parent shared by all 4xx exceptions, the retryable `AnthropicRateLimitException` included.

**Capitalization.** The network classes in Java and C# differ by one letter's case: Java writes `AnthropicIoException` and C# writes `AnthropicIOException`.

Go and Rust are absent from the table because their SDKs do not use this chain of catch clauses.